**Q: New admin here. We already use `strictKnownMarketplaces` for Claude Code plugins. Does it apply to mods too, and will it keep them off the network?**

It applies to installation and does not block requests. A mod is a plugin that runs code inside Claude Code, so the settings that restrict what users can install, such as `strictKnownMarketplaces`, decide whether a mod can be installed at all. The effect is that fewer mods load. Any mod you allow can still make requests with `$.http.fetch`, the mods API's HTTP call. To stop those for all user-installed mods, set `allowManagedModsOnly` in managed settings, or hook `http.fetch` in a policy mod of your own, with a `.catch` handler that also refuses.